Daniel, a site reliability engineer, tries to retire the identity his old build pipeline used, and the request comes back with HTTP 400. The ID in the path is correct and his token has the `org:admin` scope.

One documented cause fits: the Claude API's Archive Service Account endpoint, `POST /v1/organizations/service_accounts/{service_account_id}/archive`, rejects the request with 400 if any live federation rule still targets that service account. Live means not archived. Federation rules are the objects that reference a service account and hold its authorization, and a single live one is enough to block the call.

Daniel has two ways to clear each blocking rule. He can archive the rule, or he can change its target to another service account. Once no live federation rule points at the old pipeline's service account, he sends the archive request again.